**Can a coworker pick up my thread with Claude in Slack?**

*Back when we used the older Claude in Slack, each request started fresh. If I hand a thread to a colleague now, does Claude start over for them?*

That was the earlier generation, which spawned sessions per request and is now retired. In Claude Tag, a session is the unit of work behind one conversation, and each Slack thread binds to one persistent session. Anyone in the channel can continue that session by replying in the thread. Your colleague only has to reply in your thread to carry on the same session you were using.